"Who actually downloads the file and links the bucket?" asks a developer at a bakery order-forecasting startup. He has plenty of Google Cloud permissions and assumed the whole task of storing Claude safety data in the company's bucket was his.

Customer-owned storage in Enterprise Frontier Safeguards (beta) keeps a workspace's Sealed Safety Data in a Google Cloud Storage bucket in the startup's own account. Getting the setup file and connecting that bucket is the job of an Organization Admin in the Claude Console.

The startup uses Claude Models on Google Cloud (Anthropic managed). There, the Organization Admin is someone with `roles/claude.admin` on the Google Cloud project whose organization will use the bucket. He checks who holds `roles/claude.admin` on that particular project and asks that person to fetch the file and make the connection.